A loop that repeats an identical prompt can still make progress if the results of each attempt persist. When Claude's work stays in files and in git history, a later iteration sees what earlier ones did and adds to it step by step. No output is passed back as input, and Claude is not holding a conversation with itself. This is the self-reference mechanism of Ralph Loop, the Claude Code plugin implementing the Ralph Wiggum technique, and the reason its loop is called "self-referential."